**`order_by=time&order=asc` in a daily report**

`order_by=time&order=asc` makes Claude's beta Usage and Cost Analytics API return days in chronological order, one step in reproducing the legacy Usage and Cost API's daily report. The request also sets `time_bucket_width=1d`, keeps the `group_by[]` values used before, and pages with `limit=1000`. The client then groups rows by `starting_at` and inserts zeros for days that have no rows. Recent days are left unfilled, as their data might not have arrived.